A solo founder is making an assistant that generates property valuation reports, each taking minutes. He wants Claude to keep chatting with estate agents during that time, but he would rather not write and maintain the code that passes tool calls and results back and forth.

Claude Platform has two routes. With async tools on the Messages API, his application owns the tool loop. It answers the slow call with a `tool_result` block whose `status` is `"running"`, declares and answers the wait tool that Claude calls when idle, tracks running calls, and sends each outcome when it's ready.

To have Anthropic run the tool loop, he can use async tools in Claude Managed Agents instead. That route matches his preference, while the Messages API suits a developer who already has a loop or wants to build one.